**First week using Claude Platform on AWS. Our long chats need summarizing without losing the latest exchanges. Which models should I shortlist?**

The feature you want is keep-tail compaction: older turns get summarized, and the most recent turns are sent after the summary word for word. It is in beta on the Messages API under `compact-2026-09-04`. Claude Platform on AWS supports it on fourteen models: Claude Fable 5.2, Fable 5.1 and Fable 5; Claude Opus 5.6, Opus 5.5, Opus 5, Opus 4.8, Opus 4.7 and Opus 4.6; Claude Sonnet 5.6, Sonnet 5.5, Sonnet 5 and Sonnet 4.6; and Claude Haiku 5.5. Leave the Mythos family off your shortlist, because no Claude Mythos model is listed for this platform. Amazon Bedrock and bedrock-runtime are separate platforms with different lists.